**Our "no thinking" toggle: which newer models honor it?**

*The settings page in our Ruby app has a switch that sends `thinking: { type: "disabled" }`. We offer Opus 5, Opus 5.5, Opus 5.6 and Sonnet 5.6. When should the switch be greyed out?*

Grey it out entirely for three of the four. Thinking is always on for Claude Opus 5.5, Claude Opus 5.6 and Claude Sonnet 5.6, so the Claude API returns a 400 for `{ type: "disabled" }` at every effort level.

Claude Opus 5 is conditional. It accepts disabled thinking only when effort, set through `output_config.effort`, is `high` or lower. Combining it with `xhigh` or `max` returns a 400, so lock the switch at those two levels. For the always-on models, offer an effort control instead, since effort governs thinking depth there.